Yesterday a developer got a new destination added for his build agent, and today an automated cleanup diff proposes removing it as unused. The cause is a known limit of shrink in the openshell-policy reference from `anthropics/claude-quickstarts`, which manages network rules for Claude Managed Agents in NVIDIA OpenShell sandboxes.

Shrink turns the access that sessions stopped using into a diff of `policy.yaml`, but it does not know how old a grant is. It counts uses by rule name over the window. A grant added yesterday shows no use and is listed for removal. So is a grant that promote, the step that adds used rules, renamed because the name was already taken.

The safeguard is to read the diff before merging it. In production the README treats shrink as a report, run without `--apply`, with a person deciding.